**Q: I do the books for a small business, and every month I line up the bank export against our ledger by hand. Is there anything in Claude that can take this on?**

Yes, Claude Cowork fits this job. Cowork is a workspace in Claude, available in the Claude Desktop app and, with remote sessions (check availability for your plan), on web and mobile. You hand it your bank exports and ledger files, and Claude matches the transactions across those sources, flags the discrepancies, and produces an annotated reconciliation report. Claude does the matching while you work on something else. When it finishes, you review the matches, refine anything that needs adjusting, and export the result.